**Q: Once our agent is live, my understanding is that Datadog Agent Observability tracks output quality and token usage too, and not just errors. Is that correct?**

That is correct. For agents in production, the Claude Marketplace listing says that Datadog Agent Observability traces every workflow step and monitors four things: output quality, latency, token usage and errors. Latency is the time taken to respond, and tokens are the units of text that a model processes. Datadog gives three purposes for this monitoring: catching regressions (behavior that gets worse after a change), detecting drift (behavior that shifts over time) and controlling costs.